**Q: We run a self-hosted Git server and a separate file server, and Anthropic services connect to both. Do they see the same source ranges?**

They overlap only partly. Anthropic's requests to Git hosts can come from `160.79.104.0/21` or `153.61.216.0/21`. That same pair serves connectors, webhooks, inference hooks, encryption key services, identity federation, OpenTelemetry trace deliveries and Claude Tag's connected services. File downloads use a different pair: `160.79.104.0/21` or `153.61.208.0/21`. In each case either range may be the source, so allow both.

This breakdown doesn't cover every kind of traffic. On Claude Platform on AWS, OpenTelemetry trace deliveries come from other addresses, and there and on some other clouds and regions some calls come from unlisted addresses. Those can change.